Someone who needs to write up a legal request, narrow down which law firms to approach, and then weigh the firms' proposals against one another can do those three things in Claude. The marketplace plugin that offers this is called Lumnia, and its listing names drafting, shortlisting and proposal comparison as what it lets users do.